**Do Opus executors need extra prompting to use the advisor?**

*I had to push Claude Haiku 4.5 to consult the advisor on coding jobs. I'm moving the executor to `claude-opus-5` now. Same treatment?*

Usually not. The advisor tool (beta, Claude API) lets the executor, the model doing the work, get guidance from a higher-intelligence advisor model. Claude Haiku 4.5 applies the default guidance conservatively, which hurts on coding. Opus executors, such as the supported `claude-opus-5`, typically consult at an appropriate rate with no additional prompting. Anthropic does offer a checkpoint prompt for increasing Opus advisor calls, but it is reserved for cases where you have seen Opus skip consults that would have helped, and it should not be a default.